**Q: The real MCP server is `docs-mcp.example.corp`, so that's the hostname for the proxy cert I'm issuing, right? Claude Enterprise MCP tunnel, Docker Compose.**

No. With the "Your own server certificate" option, the certificate for the tunnel's proxy names hostnames under the tunnel domain, which is shown on the tunnel's page in claude.ai. You have two ways to name them:

- The wildcard `*.<your-tunnel-domain>`
- The hostname of each route

A route is a named entry in the proxy config that points to one of your servers. For a route named `docs` on the tunnel domain `abc123.tunnel.anthropic.com`, the hostname is `docs.abc123.tunnel.anthropic.com`. The wildcard form for that same domain is `*.abc123.tunnel.anthropic.com`.